The Zoom SCIM2 API uses different HTTP methods for updating groups and updating users. As listed in the Zoom Plugin's SCIM2 reference in Anthropic's knowledge-work-plugins repository, a group update is a PATCH request, while a user update is a PUT request. PATCH also exists on the user path, but there it deactivates the user:

```
PATCH  /scim2/Groups/{groupId}   Update a group
PUT    /scim2/Users/{userId}     Update a user
PATCH  /scim2/Users/{userId}     Deactivate a user
```